Two days before a wedding-venue finder goes live, its developer is collecting AWS permissions one ticket at a time so that he can route the chatbot's records to the company's own S3 bucket. He would prefer a single grant.

He is setting up Enterprise Frontier Safeguards (EFS), a beta feature that he turns on per workspace on Claude Platform on AWS. The `AnthropicFullAccess` IAM policy suits him. It gives the IAM principal that he signs in with the permission to set up storage, and it also contains both AWS STS actions that the principal needs:

- `sts:GetWebIdentityToken`
- `sts:TagGetWebIdentityToken`

If his company writes its own policy instead, that policy has to grant the storage permission and each of the two STS actions explicitly. Attaching his own encryption key would also require the KMS permissions for that key.